Once Devraj and Claude agreed on what his protocol-scaling instructions should cover, he nearly told Claude to just save them. Then he realized he had no idea what the saved text would actually say.

Before a Claude skill (written instructions Claude opens when a job matches them) is saved, its instructions should be read. In the same chat where the skill was scoped, Devraj can send the prompt from Claude Academy's AI Fluency for Scientists (beta) course:

```
Now write the skill. Show me the markdown instructions before you save it.
```

He reads the markdown, removes anything confusing or unnecessary, and then tells Claude to save the skill under a name he will remember. If Claude can't save skills for him, he asks Claude for a step-by-step guide.